**Decision guide: when business-pulse acts and when it asks**

Business-pulse is a skill in Anthropic's small-business plugin (GitHub repository anthropics/knowledge-work-plugins) that gives an owner a "pulse," a briefing on the business. Its reference file `gotchas.md` sets out four known failure modes as Good/Bad pairs. Two concern tools that misbehave: QuickBooks returning an unexpected state, and Gmail auth failing mid-pulse. The other two concern permission: asking before pulling data, and writing to Slack without explicit confirmation. Those last two decide when Claude proceeds and when it stops to ask.

**Is the step a data pull for the pulse? Proceed.** By invoking the pulse, the owner has implicitly approved the pull. The skill therefore tells Claude not to ask "should I check QuickBooks?" or "can I read your emails?" Such questions cost round trips before anything useful arrives, defeat the skill's purpose and wear down trust in it as an autonomous assistant. The Good example reads:

```
Owner: "catch me up on the business"
Claude: [immediately dispatches all parallel tool calls]
        → presents pulse in one response
```

**Is the step a post to Slack? Ask first.** Slack posts land in channels that other people can see, so posting automatically could embarrass the owner or spam a team. In the Bad example, Claude announces "I've posted this to #general." although the owner never asked, and the whole team now has the financial data. The Good example reads:

```
Claude: [at end of pulse]
        "Want me to post this to Slack? If so, which channel?"
```

The write is allowed only once the owner supplies a specific "yes + channel name." The instruction to Claude is "Never assume."